Suppose a network connection drops halfway through `terraform apply`, just after a request to create an object was sent. The request may have succeeded, so sending it again could produce two copies. For that reason, most creates get no automatic retry from the Anthropic Terraform provider (`anthropics/anthropic`), whether the cause was a lost connection or a server error. In both cases, and also when the apply itself was interrupted, the object might exist while Terraform state has no entry for it.